The restock skill in Anthropic's Small Business plugin instructs Claude never to send a purchase order (PO) or a vendor email without the business owner's approval. The reason it gives is short: "One spends money, the other spends goodwill." The skill also warns Claude against reading the owner's approval of the buy list, the list of items to reorder, as approval to send. It describes these as two gates and two decisions.